The video injection flow of the Zoom Video SDK for Windows is the sequence by which custom frames reach a session. As the Zoom plugin's Send Raw Video example lays it out, the flow begins with a video source, which may be a file, a camera or generated content. Frames are converted to YUV420 (I420). The application receives a sender object in `IZoomVideoSDKVideoSource::onInitialize()` and then calls `IZoomVideoSDKVideoSender::sendVideoFrame()`, after which participants see the custom video.

```cpp
// in onInitialize
m_sender = sender;
// later, once per frame
m_sender->sendVideoFrame(yBuffer, uBuffer, vBuffer, m_width, m_height, ySize, 0);
```